**Q: Which traits of AI agents create security concerns, per Anthropic?**

Five are listed in Anthropic's Zero Trust for AI agents guide, among the security considerations that come with agentic systems:

1. **Executing operations without human approval at each step.** Agents act without a person initiating or approving every step.
2. **Tool access.** Agents interact with APIs, databases, file systems and external services.
3. **Making decisions.** Agents interpret instructions and choose how to accomplish goals.
4. **Context persistence.** Agents maintain memory across sessions.
5. **Multi-agent coordination.** Agents communicate with other agents.

The guide attaches a concern to each trait, such as harm at machine speed for the first and new data protection needs for the fourth.